**I'm writing a validation step that fails the pipeline on any `null` chat tag value. The tag is mandatory for our members, so that's safe, isn't it?**

It isn't, and the check would fail on normal data. In a Usage and Cost Analytics API report (beta header `analytics-usage-cost-2026-08-24`) grouped by `tags.claude_apps[<key>]`, the grouping for chat and session tags, rows with no value are expected even if the tag is required. Usage in any chat or session that had no value for the tag goes into those rows, and that includes every incognito chat. Treat a `null` row as a legitimate bucket of usage and cost rather than as a sign of a broken response.